**A blank reasoning string isn't a free one**

Someone estimating cost from visible text alone would count a reply of `C` as nearly nothing. A sample Messages API response from `claude-opus-5-6` with that answer reported 31 output tokens, since Claude's thinking is billed as output too. No summary of the thinking had been requested, so the block that represents it came back with an empty string in its `thinking` field. To bring such counts down, the setting to change is the effort level: a lower level uses fewer tokens.